**My loop filters Claude's response to text and tool calls before appending it to `messages`. Any harm in that?**

Remove the filter. In a Messages API tool loop with interleaved thinking, which is Claude's reasoning between tool calls, each response has to go back whole. That means the thinking blocks stay alongside the `tool_use` and text blocks, in the assistant message that comes before the user message holding the next `tool_result`.

With a model such as Claude Opus 5.6, thinking blocks can show up in any response of the loop, so the rule applies on every round and not just the first. Caching is affected too: since more thinking blocks sit between tool results, dropping or clearing one invalidates more of the cache.